**Troubleshooting: there is no option to join the Development Partner Program**

**Symptom.** You want your organization to take part in Anthropic's Development Partner Program, the optional program for sharing Claude Code sessions with Anthropic, but you cannot find a way to join in your Claude Console settings.

**First, confirm the location and your role.** On prepaid billing, the "Join" button sits in the Development Partner Program section under Settings > Privacy controls in Claude Console. Opting in is a task for an admin whom the organization has authorized to enter into agreements. If you have looked in the right place and the option is missing, check the two causes below.

**Cause 1: the account is on a zero data retention agreement.** Accounts under Anthropic's zero data retention agreement cannot take part in the program. The missing option is expected behavior: these accounts are not eligible, so their settings do not show it.

**Cause 2: the organization is on invoice billing.** Invoice-billed organizations do not see the option to join in their settings either, but for them the missing option does not settle the question of eligibility. Contact your Anthropic account executive, who can tell you whether your organization qualifies.

| Account situation | Join option in settings | What to do |
|---|---|---|
| Eligible account on prepaid billing | Under Settings > Privacy controls | An authorized admin clicks "Join" |
| Invoice billing | Not shown | Ask the Anthropic account executive about eligibility |
| Zero data retention agreement | Not shown | The account is not eligible |